Adopting self-hosted Claude Managed Agents puts the operational work on you. The server, the database behind it, and the sandboxes where agent tools execute are all yours to run and yours to secure. Releases are your job as well: you install each one yourself. If tools running on your infrastructure is all you need, self-hosted sandboxes leaves the service with Anthropic.